Slash commands in Claude Code, typed as `/<name>`, can be unavailable for three reasons, each with its own message:

- The account: `/<name> needs a Claude subscription`
- The provider: `/<name> isn't available with <provider>`
- An environment variable: `/<name> isn't available while <VARIABLE> is set`

A command that Claude Code doesn't recognize gets a different response, `Unknown command: /<name>`, which may or may not include a `Did you mean` suggestion.